Setting `egressGateway.ownAPIPortPolicy: true` in `cma-server-values.yaml` leaves API port 8400 to your own network policies when a self-hosted Claude Managed Agents deployment on Kubernetes uses the egress gateway, `cma-egress`. Those policies must then admit each of the following on port 8400:

- Your clients or load balancer
- The dispatcher and the sandboxes, in the `cma` namespace
- Pods in the `cma-server` namespace that carry the label `anthropic.com/role: environment`